A Claude Desktop Code tab session offers several ways to check Claude Code's work. You can review diffs and comment on them, then follow the resulting pull request (PR) through CI. The Browser pane previews your running app while Claude verifies its own changes, and external sites can be opened alongside that preview. For iOS projects, the iOS Simulator pane lets you watch Claude run and test the app.